Moving from Head of Engineering at Grab back to an individual contributor (IC) role, after having already switched between the manager and IC tracks before, is the career history behind one of the guest lectures listed on claude.com. The engineer who made that move holds the title of Senior Principal Software Engineer at Grab. He is Ryan Law, named as the speaker of "Back to Individual Contributor (IC)", scheduled for December 17, 2026.